Last spring, a freelancer building a screenplay-feedback tool dug into the installed Claude library, found an importable function that no guide mentioned, and called it to save twenty lines. Today, after a modest update, that import fails.

The Anthropic Python SDK's versioning policy allows this. The package generally follows SemVer (semantic versioning) conventions, but changes to library internals that are technically public yet not intended or documented for external use may be released in a minor version, even when they are backward incompatible. Being importable doesn't protect a function until the next major release.

The freelancer's fix is to rebuild that step on documented calls, which the Python API Reference lists by method and parameter. For example:

```python
from anthropic import Anthropic

client = Anthropic()

message = client.messages.create(
    max_tokens=1024,
    messages=[{"role": "user", "content": "Critique this scene's pacing."}],
    model="claude-opus-5-6",
)
```